**The Credit burndown chart on the Claude for Government Analytics page**

**Credit burndown** is a chart on the Claude for Government Analytics page, with a CSV file that counts spend the same way. Both count the spend of all organizations on the billing account together, apart from deactivated organizations. On a shared billing account, the chart and its CSV can therefore differ from the totals returned by the Analytics API, the beta HTTP API for an organization's token usage and estimated cost.